Custom tools in Claude Managed Agents work as an exchange of events: the session emits a request, and your PHP code returns the output. A permission check sits between the two. If the request's `evaluated_permission` is `deny`, do not execute the tool and do not reply; if it is `ask`, confirm the call first and only then execute. The request is the `agent.custom_tool_use` event (`$event` here), and the reply is `user.custom_tool_result`, delivered with `$client->beta->sessions->events->send`.

```php
$reply = [
    'type' => 'user.custom_tool_result',
    'customToolUseID' => $event->id,
    'content' => [['type' => 'text', 'text' => 'Lint finished with no warnings.']],
];
$client->beta->sessions->events->send($session->id, events: [$reply]);
```